**Q: I highlight code constantly while reading, and it ends up in my Claude messages in VS Code. If I disable that, do I lose the ability to share a selection?**

You don't lose it. In the Claude Code VS Code extension, `claudeCode.attachSelection` is the setting that adds text selected in the editor to your messages and displays it in the prompt box. Its default is `true`, and it needs extension v2.1.300 or later.

Uncheck it and highlighted text is no longer attached automatically. When you do want Claude to see a particular selection, you can still add it deliberately as an @-mention in the prompt box. Search VS Code's settings for the full name to find the option.